**Q: Default browser policy in Claude Desktop on 3P is `block`. How do I let Claude use a few specific sites?**

List them in `builtinBrowserAllowedDomains`, a string array that Claude Desktop on third-party deployments has supported since 2.2553.0. When `builtinBrowserDefaultDomainPolicy` is `block`, Claude may open, read, and act on the listed sites in the built-in browser. Users can still view other sites themselves.

```json
{
  "builtinBrowserDefaultDomainPolicy": "block",
  "builtinBrowserAllowedDomains": ["example.com"]
}
```

Listing a site does not override a block. If `builtinBrowserBlockedDomains` or Anthropic's site safety list blocks it, it stays blocked to Claude. The case is different where the safety list only asks for confirmation: Claude then works with a listed site and does not ask each time.